**Q: How do I see which model each agent runs on when listing them with `anthropic_beta_bedrock_agents`? How much detail is there?**

Read the nested `model` attribute on each item. In the Anthropic Terraform provider, which is in public beta, the `anthropic_beta_bedrock_agents` data source uses `model` to give the model that the agent uses. The detail is limited: a list returns only the model's `id`, which is a string. Because `model` is a nested attribute rather than a plain string, you reach the value through `model.id`:

```hcl
data "anthropic_beta_bedrock_agents" "all" {}

output "agent_models" {
  value = { for a in data.anthropic_beta_bedrock_agents.all.items : a.id => a.model.id }
}
```

The output pairs each agent's `id` with the `id` of its model.